**Can I just grab the chart and image digests from the registry? If cosign says the signature is valid, that seems good enough to me.**

Take them from the MCP tunnel releases page. Older signed releases of the Claude Enterprise MCP tunnel also pass the signature check, so a valid signature alone doesn't show that you have the release you meant to deploy. From the releases page, copy the chart version and three digests: one for the Helm chart, one for the `tunnel-gateway` image and one for the `tunnel-client` image. Each digest begins with `sha256:`. That page is also where to look if the signing identity changes, since it gives the new value for cosign's `--certificate-identity-regexp` flag.